**How quickly `programs.efs.features` fills in with `active`**

`programs.efs.features` on a Claude Platform user profile lists four Enterprise Frontier Safeguards (EFS) features: `data_retention_exemption`, `cmek`, `storage`, and `human_review_exemption`. For a customer that the platform marked for EFS, Anthropic's approval is usually followed within seconds by all four reaching `active`. The process can take a few minutes instead, so a profile retrieved immediately after approval may not yet show every feature in that state.